**Briefing: safeguards in the Claude for Financial Advisors plugin**

The contributing guide for anthropics/claude-for-financial-advisors, Anthropic's plugin of advisor workflows for Claude Cowork, sets five design rules.

*Client data stays out of the repository.* Real statements, holdings, names and account numbers are never pasted in, and redacting them does not make them acceptable. Demo material must be clearly fictional.

*External writes wait for the advisor.* A skill may draft a CRM note, a task or a client message, but it must stop and ask for approval before anything leaves the session.

*Trades are neither recommended nor executed.* Skills describe options and surface data, and the decision belongs to the advisor.

*Client-facing output routes through `/compliance`.* When a skill produces something that a client might see, the skill has to say so and point at the compliance check.

*A missing connector is not a reason to fail.* A connector is a link to a third-party system, and when one is unavailable the skill falls back to paste or upload.

Two skills also consult `providers/`, the folders of provider-specific instructions. Onboarding reads the folder of each system the advisor has just connected to find an example for a new advisor that requires no client data; `providers/cais/new-advisor-example.md` is one. Post-meeting, which turns a meeting transcript or artifact into a CRM note and action items, reads a research provider's folder ahead of its single search for the piece named in an action item.

Security concerns follow `SECURITY.md` rather than a GitHub issue. Ordinary issues can be opened, but they may go unanswered.